**Q: We keep Chat and Cowork off in our third-party Claude Desktop deployment with `chatTabEnabled` and `coworkTabEnabled`. Can we rely on those keys long term?**

No. Claude Desktop v18.57950.1 (2026-12-08) deprecated three keys for third-party (3P) deployments: `coworkTabEnabled`, `chatTabEnabled` and `chatAdvancedFileAnalysisEnabled`. The release set 12:00 PM PT on December 17, 2026 as the time when the app stops reading them.

Where these keys keep both Chat and Cowork off, both turn on at that time, or when you remove the settings, unless `desktopHome` is `off`. To keep both off, set `desktopHome` to `off`, and do so before you remove the deprecated keys.